**When to choose an RTMS bot**

An RTMS bot, which uses Zoom's Real-Time Media Streams, is recommended by the Zoom plugin's RTMS example for passive transcription and analytics. The example, part of Anthropic's knowledge-work-plugins repository, names four situations for choosing it over a Meeting SDK bot: you only need to observe or transcribe, you want minimal resource usage, you prefer invisible operation, or you are processing external meetings (with permission).